**Could I attach the vaults for both of our tracker accounts to a session and let the agent pick one per call? They share an MCP URL.**

A Claude Managed Agents session uses one credential for each MCP server URL, so the agent can't switch between them. With workload authorization grants (beta), give each account its own `wag` credential in its own vault, with `aud_tenant` (your account's identifier on the authorization server) set to `acme-prod` in one and `acme-sandbox` in the other. In Python:

```python
prod = client.beta.vaults.create(display_name="Tracker prod")
sandbox = client.beta.vaults.create(display_name="Tracker sandbox")
print(prod.id, sandbox.id)
```

At session creation, reference only the vault for the account that the session should use.